**What kind of text does Claude actually write for each chunk?**

*I'm curious about contextual retrieval. Is the added text simply a shorter summary of the chunk?*

It goes beyond the chunk's own content and describes document structure and relationships. A snippet can name the section the chunk belongs to, the sections before and after it, and what the whole report covers. One example: "Section 2 of an Annual Interdisciplinary Research Review, detailing software engineering efforts to resolve stability issues in Project Phoenix. It follows the Methodology section and precedes Financial Analysis, forming part of a comprehensive report that covers ten research domains across the organization." Claude might also point out cross-references, for instance that an incident ID in the chunk, such as INC-2023-04-011, is mentioned in the Cybersecurity Analysis section too.